Calling an endpoint with an Admin API key whose scopes don't cover it makes the call fail, and the error text tells you which scopes that endpoint would accept. For an Enterprise Admin API key in a Claude Enterprise organization, scopes can't be added afterward, so the fix is a new key that includes an accepted scope. The status that signals this missing-scope case is `403 Forbidden`.